Mei runs a nightly batch of agent jobs and requeues the ones that fail because the service was overloaded. Her retry logic searches the error text for the word "overloaded", and she dislikes that a change in wording could break it.

Result messages in the Claude Agent SDK for TypeScript carry a field for this. Version 0.3.223 added `api_error_status: 529` to result messages for repeated 529 overload failures, so that SDK consumers can detect overload terminations structurally instead of matching message text.

```ts
if (result.api_error_status === 529) {
  requeue(job);
}
```

Here `result` is the result message, and `requeue` and `job` belong to Mei's own batch code. The check works on 0.3.223 or later and identifies runs that ended after repeated 529 failures.